**What a summary request returns**

When an agent asks the Claude API to summarize its conversation through server-side compaction (beta, header `compact-2026-09-04`), it should not expect an ordinary reply. The request made with the `compaction` setting is answered with a single block whose content is the summary as plain text, called the compaction block. Getting a summary is not guaranteed on every attempt. Code should read `stop_reason` first and only then decide whether the block is fit to use.